Reviewing what an AI changed in a document or spreadsheet depends on being able to see the changes. Anthropic says Claude makes them visible in Word and Excel, where they show up as tracked edits or highlighted cells. Two further safeguards appear on the same Claude product overview: citations of sources, and an ask-before-acting behavior that applies when the user prefers it.